Imagine a schedule that comes due three times while all servers in a self-hosted Claude Managed Agents installation are occupied. The result is a single run, not three. That run starts after waiting no longer than 30 minutes, a delay that lets messages from people go first. Operators who see scheduled deployments held back like this often can bring another server online or increase the value of `scheduler.max_concurrent_turns`.